**Getting the plan before the first tool call**

Users of a coding agent built on Claude Opus 5.6 may see tool calls begin before any plan has been explained. A developer who wants the plan to come first can ask for it in the system prompt. Anthropic's pattern for this, asking for progress updates, uses the following wording:

```text
Before you start, tell the user in a sentence or two what you plan to do. While you work, give the user a short update alongside your next tool call whenever you start a major new part of the work, change your plan, or launch something slow.
```